A Java developer building a weather-alert service wants an agent's `curl` commands to authenticate without the real key sitting in the sandbox. He sends a minimal create request to his self-hosted Claude Managed Agents server, skipping the field that says where the secret goes, and gets a `400` error.

He is creating an environment variable credential, in which the sandbox keeps a placeholder and the egress gateway proxy swaps in the real value. A self-hosted server requires `injection_location` on these credentials, and leaving it out is refused. The value must be this, in JSON:

```json
{"header": true}
```

The gateway places secrets only in request headers, never in a URL or body.

The field's name varies by SDK language. Java and PHP call it `injectionLocation`, while C# and Go call it `InjectionLocation`.